**We've got a pile of meeting transcripts and old blog articles. Am I right that Claude can rework those into social posts once Buffer is connected?**

Yes. Buffer, the social media planning and scheduling tool, has a plugin in the Claude Marketplace, and its listing names four kinds of starting material that you can ask Claude to turn into posts: notes, docs, blog posts and meeting transcripts. Your transcripts and articles are both on that list. The posts are written for each channel, so you could ask Claude to take one blog post and produce posts for the LinkedIn and Bluesky channels in your Buffer account.